**Apply**, **View** and **Finish setup** are Verification Portal labels you may meet while getting Enterprise Frontier Safeguards (EFS, in beta) for Claude Platform on AWS. **Apply** on the **Enterprise Frontier Safeguards** card means you need to apply. **View** on the card means your company already did. **Finish setup**, on the application's page, leads to the terms; without it, wait for the decision. If the portal won't open or none of this explains your missing access, ask your Anthropic account team or contact support.